A wildlife-rehabilitation charity runs a chat helper for volunteers who find injured animals. Its developer wants declined questions passed to a second model, so he adds one field to the request body. Every call now fails with a 400:

```text
fallbacks: Extra inputs are not permitted
```

The `fallbacks` field belongs to server-side fallback, in which the API itself retries a refused request on another model. The feature is in beta, and the field is rejected when the request carries no accepted `server-side-fallback` beta. Sending the beta header `server-side-fallback-2026-07-01` fixes that case.

The identical message has a second cause: the platform receiving the request doesn't take the field at all. Server-side fallback is offered in beta on the Claude API and on Claude Models on Google Cloud (Anthropic managed). On a platform that rejects `fallbacks`, the alternative is client-side fallback.